**We've had one agent in production for a while now. My understanding is that Anthropic's scale-up advice for something like full due diligence is to keep piling responsibilities onto that same agent. Correct?**

No. The scale-up pattern in Anthropic's financial services guide to building autonomous AI agents is multi-agent orchestration. Under this pattern, specialized agents collaborate within sophisticated workflows to solve complex financial problems, and the guide gives comprehensive due diligence and multi-asset portfolio optimization as its examples. The single-agent deployment model is described differently: it focuses on one specific use case and is where the guide tells institutions to start in order to prove value. Both are among the architecture patterns that the guide presents for financial institutions implementing Claude in Bedrock.